**Q: Python SDK, structured outputs: how do I pass the schema?**

Define a Pydantic `BaseModel` class and hand it to `client.messages.parse()` as `output_format`. The class describes the JSON schema that Claude's response will follow:

```python
from anthropic import Anthropic
from pydantic import BaseModel

client = Anthropic()


class Classification(BaseModel):
    category: str
    confidence: float
    tags: list[str]
    sentiment: str


feedback_text = "Great product, but the delivery was slow."
response = client.messages.parse(
    model="claude-opus-5-6",
    max_tokens=1024,
    output_format=Classification,
    messages=[{"role": "user", "content": f"Classify this feedback: {feedback_text}"}],
)
```

Note that `output_format` receives the class itself, `Classification`, rather than an instance of it. The remaining arguments set the model (`claude-opus-5-6` here), the token limit and the user message containing the text to classify. Once the Claude API call returns, the parsed result is in `response.parsed_output`.